Tool search can defer an MCP server's tools, leaving them out of the initial prompt. In the TypeScript Agent SDK, a developer who wants an in-process server's tools present from the start can turn that deferral off at the server level. A setting of the same name exists for single tools in `tool()`, and the two combine. The server-level switch is `alwaysLoad: true` in `createSdkMcpServer()`.

```typescript
createSdkMcpServer({ name: "notes", alwaysLoad: true });
```